**The `algorithm` field and the form of a checkpoint signature**

`algorithm`, a field of each verifier key in the Access Transparency transparency log (beta, Compliance API), determines what form that key's checkpoint signatures take. Both forms concern the note body, meaning every byte before the checkpoint's blank line, trailing newline included.

* `ecdsa_p256_sha256`: the signature is ECDSA P-256, encoded as ASN.1 DER, computed over the SHA-256 of the note body.
* `ml_dsa_65`: the signature is ML-DSA-65 as defined in FIPS 204, computed over the note body, and the context string is empty.